`ContextManagement` is the request property that turns on context editing, a beta feature, in the Claude API C# SDK. It takes a `BetaContextManagementConfig`, whose `Edits` list can hold a `BetaClearToolUses20250919Edit` to clear tool uses. The request goes through `client.Beta.Messages.*` with the flag `context-management-2025-06-27` in `Betas`. The flag `compact-2026-01-12` is incorrect for this edit, because it belongs to `BetaCompact20260112Edit`. The `...` below stands for the edit's optional settings.

```csharp
Betas = ["context-management-2025-06-27"],
ContextManagement = new BetaContextManagementConfig
{
    Edits = [new BetaClearToolUses20250919Edit { ... }]
},
```